The Commercial Terms of Service and the Consumer Terms of Service are the two Anthropic agreements that license use of Claude Code. Which one applies depends on how a person accesses Claude. The Commercial Terms, published at https://www.anthropic.com/legal/commercial-terms, cover Team, Enterprise, and Claude API users. The Consumer Terms, published at https://www.anthropic.com/legal/consumer-terms, cover Free, Pro, Max, and Ultra users.